A flooded regulatory digest points to a materiality threshold set too low, while missed obligations with deadlines point to one set too high, and an outdated threshold yields outdated triage. The tiers in question, always material, review-worthy and FYI, reflect a team's own risk calibration rather than law, so they need confirming before any scheduled run is turned on. They sit under `## Materiality threshold` in the regulatory-legal configuration and are read by `materiality-filter`, a worker in Reg Monitor, Anthropic's claude-for-legal Managed Agent template for regulatory feeds.